Yuki, a freelance translator, has recurring Claude jobs saved on her desktop computer and wants them to run while she travels. One of them processes files in a project folder.

Scheduled tasks in Claude Cowork can move to the cloud, where they run even when the computer is asleep. Claude Desktop can move a task saved on the computer automatically while the app is open. To move one herself, Yuki opens the task's menu and selects **Move to cloud**. A task that uses a folder still needs the computer after it moves, so her folder job won't become independent of the desktop.

She should also weigh a permissions warning. After a task moves, its runs can read, change, and run commands on files in the task's folders without waiting for anyone's approval, whatever the task's permission mode. They delete files there only after a person approves.